"Process Media Data" is step five of the RTMS (Real-Time Media Streams) bot flow in the partner-built Zoom plugin's RTMS bot guide, published in Anthropic's knowledge-work-plugins repository. The guide lists three kinds of data at this step. Audio arrives as Opus/PCM streams per speaker, video arrives as H.264 encoded frames, and transcription arrives as real-time text with speaker labels.